**Q: I run a legal department with several specialties under one roof. Which roles was the Legal Productivity Plugin built to serve?**

A: The README for the Legal Productivity Plugin, in Anthropic's anthropics/knowledge-work-plugins repository, names four target personas within in-house legal teams, each with its typical work:

- **Commercial Counsel** handle contract negotiation, vendor management and deal support.
- **Product Counsel** handle product reviews, terms of service, privacy policies and IP (intellectual property) matters.
- **Privacy / Compliance** staff handle data protection regulations, DPA (data processing agreement) reviews, data subject requests and regulatory monitoring.
- **Litigation Support** staff handle discovery holds, document review prep and case briefings.

For every one of these roles, the plugin assists with workflows and does not provide legal advice.